`scripts/clear-addin-cache.sh` (macOS) and `scripts/clear-addin-cache.ps1` (Windows) are helper scripts in Anthropic's claude-for-msft-365-install plugin for the Claude for Office add-in. They clear a stale sideloaded (locally installed) manifest for a single add-in `<Id>` and never affect other add-ins. The scripts work through direct `rm` and registry edits and do not call `office-addin-dev-settings`; the plugin's `debug` command says that tool's removal path "has burned us on customer calls."

```bash
./scripts/clear-addin-cache.sh --id <GUID> --apply
```